**Streamed text that appears once across a pause**

An application that displays Claude's output as it streams doesn't want the opening paragraphs shown again after a paused turn continues. An Anthropic SDK client created with an auto-resume helper avoids that, since its stream leaves out what came before the pause. The same setup turns the feature on and attaches the beta header for requests through the beta messages interface, for example `client.Beta.Messages` in Go and C#. This is automatic resuming of Resumable Messages, in beta on the Claude API.